**A plugin usage field whose meaning will change**

Code that needs the plugin and marketplace name from Claude API plugin analytics can read `qualified_plugin_name`, and code that needs the ID of the organization's own plugin can read `organization_plugin_id`. A third field duplicates the first for now, but a future API version will fill it with the plugin's ID, the one currently exposed as `organization_plugin_id`. That changing field is `plugin_id`, returned by the beta Get Plugin Usage endpoint at `GET /v1/organizations/analytics/plugins`.